**No mid-conversation tool changes on your model, and a tool has to go**

Your application answered a `render_video` call with `status: "running"` on the Claude Messages API, so the async tools rules keep that tool defined in every later request. Now the tool should be out of use, but the model doesn't support mid-conversation tool changes (beta), so a `tool_removal` block isn't an option. Leave the definition alone. Whenever Claude calls the tool again, tell it in text that the tool is unavailable, and mark that reply as a `failed` result:

```json
{
  "type": "tool_result",
  "tool_use_id": "toolu_14",
  "content": "render_video is no longer available.",
  "status": "failed"
}
```